A list of badge earners for a team newsletter needs two things from Claude Academy, Anthropic's site of courses on using Claude: whether each member got a course's badge, and when. One field on the Admin API's enrollment record covers both. A PHP developer reads it as `badgeIssuedAt`, a Java developer calls `badgeIssuedAt()`, and C# or Go code uses `BadgeIssuedAt`. In the JSON response its name is `badge_issued_at`. The enrollments endpoint is for Claude Enterprise organizations, except those with HIPAA readiness enabled.